Checking four hundred web pages for accessibility problems takes an agency's single agent most of a day, yet each page can be checked independently. The developer wonders whether one model could divide the job, hand out the pieces, and assemble the findings.

Claude Fable 5.2 suits the coordinating role: early testers had good results with it as the planner and orchestrator for other models. It would delegate batches of pages to subagents, the helper agents it starts through a tool in the harness. Delegation can speed up work that runs well in parallel, and this audit is that kind of work.

Cost is the thing to watch, since subagents can account for a large part of what a session costs. Before running the full audit, the developer should check which model the subagents use by default.